**Connectors added by URL: where the connection starts**

A connector is how an MCP server, a program that supplies tools, appears to people who use Claude. When someone adds one by URL on claude.ai, in the Claude desktop and mobile apps, or in Cowork, Claude connects to the server from Anthropic's infrastructure over the internet. The request doesn't come from that person's device. As a result, an address like `http://localhost:3000/mcp` isn't reachable from those surfaces, and the server needs a public HTTPS URL instead.